Support for the `claude-opus-4-7` model reached Anthropic's command-line tool on 2026-04-16, eight days after the tool's initial release. Token budgets and `user_profiles` were added to its API coverage at the same time. All three additions shipped together in `ant` CLI 1.2.0, the release that followed 1.1.0 in the anthropics/anthropic-cli repository.